**Can I hide things like the invite and record buttons in Zoom's full-page web meeting UI?**

Yes, through boolean options on `ZoomMtg.init()` in Client View of the Zoom Meeting SDK for Web. All eight of these default to `false`:

- `disableInvite` hides the invite button.
- `disableCallOut` hides the call out option.
- `disableRecord` hides the record button.
- `disableJoinAudio` hides the join audio option.
- `disablePreview` skips the audio/video preview.
- `hideShareAudioOption` hides the "Share tab audio" checkbox.
- `disablePictureInPicture` disables picture-in-picture (PiP) mode.
- `disableZoomLogo` removes the Zoom logo and is deprecated.

For the two buttons you named, set them alongside the required `leaveUrl`:

```javascript
ZoomMtg.init({
  leaveUrl: '/meeting-ended',
  disableInvite: true,
  disableRecord: true
});
```